**We spent months tuning our prompts, effort setting and output cap on Claude Opus 5. Those transfer to Claude Opus 5.6 unchanged, right?**

Treat all three as open again. Whatever model you start from, a Messages API migration to Claude Opus 5.6 includes testing several effort levels, revisiting your output token limit, and reviewing your prompts. Effort deserves particular attention in your case: the default is lower on Claude Opus 5.6 than on Claude Opus 5, so set the level explicitly. You also can't disable thinking on Claude Opus 5.6, so budget for thinking tokens. If the prompt review changes `system`, apply that edit in new conversations; in a running one, you might need to drop the failing blocks.